**Two checks before running Claude Mythos 5.2 at zero retention**

Does the organization qualify, and is the workspace's traffic free of protected health information (PHI)? Those questions decide whether one zero data retention route is open for Claude Mythos 5.2 or another Covered Model, meaning a model that normally requires 30-day retention. The route is EFS ZDR (beta), which an organization uses by qualifying for and setting up Enterprise Frontier Safeguards (EFS). PHI must never go to a workspace using EFS, which isn't covered under a Business Associate Agreement.